**Q: The proxy refuses to dial my MCP server and complains that its IP "is not a private address". The server works fine otherwise. Why would a Claude Platform MCP tunnel care?**

The full log line, `IP validation failed: <ip> is not a private address`, tells you the upstream MCP server's hostname resolved outside RFC1918. In MCP tunnels on Claude Platform (research preview), the proxy by default dials only those private ranges, as SSRF protection: `10.0.0.0/8`, `172.16.0.0/12` and `192.168.0.0/16`.

If the address is legitimate, add the narrowest covering CIDR to `upstream.allowed_ips`. That setting replaces the RFC1918 default rather than extending it, so also list the private ranges your other upstream servers use. Avoid `0.0.0.0/0` outside local testing, because it disables SSRF protection entirely.